# Prompt review: asking Claude.ai to verify a paper's numbers

A graduate student uploaded a manuscript and its supplementary data to Claude.ai and drafted this message:

```text
Check the stats in this paper.
```

**Comment 1: no purpose is given.** An upload like this should come with the reason for examining the paper. "These results seem surprising and I want to understand them better" works, and so does "I'm considering citing this extensively."

**Comment 2: "the stats" is undefined.** A stronger prompt names the targets, which are every p-value, mean, standard error, sample size and test result, and asks Claude to run each analysis itself on the actual data.

**Comment 3: no reporting format is set.** Ask for three items per claim: the paper's stated value, Claude's calculated value, and whether they agree.

**Comment 4: nothing asks for problems to be flagged.** The student can list the kinds of trouble to surface.

The revised message:

```text
These results seem surprising and I want to understand them better.
Extract every p-value, mean, standard error, sample size, and test result,
and rerun each analysis on the attached data. For each claim, show what
the paper states, what you calculated, and whether they match. Flag wrong
tests for the data type, sample sizes that don't add up, and p-values
that seem mathematically questionable.
```

**Comment 5: the figures can follow.** Once the verification is back, a follow-up message can ask Claude to hold the paper's graphs, charts and tables against the raw values, confirming for instance that a figure's bar heights, error bars and data points agree with the data. This catches errors or misrepresentations in the visuals.